A developer-tools owner wants a weekly list of plugins newly attached to each team's Claude Code access policy. Today he collects it by emailing administrators.

The Compliance API feed has the information:

```
GET /v1/compliance/activities?activity_types[]=ccr_agent_proxy_profile_updated
```

Each result records an edit to a Claude Code agent proxy profile, a named, reusable bundle of access policy. Its optional `plugin_ids_added` array lists the plugins the update added to the profile, as identifiers like "plugin_01HX...", in sorted order and with at most 100 entries.

An empty array needs care. It is empty when the update added no plugin, but it may also be empty for an organization that uses customer-managed encryption keys, or when that is not known. He checks `plugin_ids_incomplete`, which indicates when the list may be incomplete, before writing "no new plugins" in his report.